**At what point do I need to pull in an Owner? I'm scheduling people for a CA change on a Claude Enterprise MCP tunnel where the server certificate is ours.**

Book them early. Once you've recorded the old fingerprint and created the new certificate authority (CA), the next step is adding that CA to the tunnel, and you do that with an Owner. It comes before deployment: no server certificate issued by the new CA goes onto an install until the CA has been added.

The order is record the old fingerprint, create the new CA, add it with an Owner, and then renew the server certificate from it on every install. You'll need an Owner a second time at the end, to revoke the old CA after the tool-call test passes.